Claude Fable 5 achieved 89.4% in Balyasny Asset Management's evaluation, versus 86.1% for the firm's prior production model. The comparison applies to the relevant subset of the evaluation and spans thousands of tasks, according to Chief AI Officer Charlie Flanagan, who reported it in an interview published on September 17, 2026. He said the model stood out most in complex planning, analysis and agentic execution.